Monthly credits for the Claude API come with Claude Max, Ultra, and Team plans. On the Claude Team plan for scientists, each Standard seat earns $20 USD and each Premium seat earns $100 USD. The credits for all seats are pooled into one monthly balance, and that balance is capped at $500. A group with five Standard seats and two Premium seats, for example, receives $300 per month.